An Enterprise Admin API key may be able to fetch a flagged message that was sent with a user profile through the Safety Cases API, which is in beta on Claude Platform. Two qualifiers apply: only some of these keys have the ability, and only in some organizations. The other credential for message reads, an access token with the `flagged_messages:read` scope, can never read a user-profile message and receives a 404 error for it.